**I've seen two different things passed as `agent:` when starting Claude Managed Agents sessions in Ruby, sometimes just an ID and sometimes a hash. Is one of them wrong?**

Both are valid ways for `client.beta.sessions.create` to reference an existing agent in the Anthropic Ruby SDK. The short form passes only the ID:

```ruby
session = client.beta.sessions.create(
  agent: agent.id,
  environment_id: environment.id
)
```

The typed hash form carries `type: "agent"`, the ID and the agent's version:

```ruby
session = client.beta.sessions.create(
  agent: {type: "agent", id: agent.id, version: agent.version},
  environment_id: environment.id
)
```

In both snippets, `agent` came from `client.beta.agents.create` and `environment` from `client.beta.environments.create`. Agents are versioned, and each version is immutable, so the hash form is the one that lets you name a version explicitly alongside the ID.